Maarten works as company counsel for a bicycle wholesaler in Utrecht. He has just installed an AI tool for reviewing contracts and wonders whether its sample negotiating positions suit agreements under Dutch law.

They cannot be relied on as they stand. The tool is Anthropic's Legal Productivity Plugin (GitHub repository anthropics/knowledge-work-plugins), and its default playbook examples, the sample standard positions for contracts, reflect U.S. legal positions and jurisdictions: Delaware, New York and California.

The plugin's disclaimer says that users who operate under different legal systems, such as the EU, UK, Netherlands or Australia, must customize the playbook in `.claude/legal.local.md`. The customized file has to reflect their jurisdiction's specific legal requirements, standard contract terms and compliance obligations. Maarten needs to finish that editing before relying on the plugin's analysis, and a licensed attorney should still review the results.